Grace, a marine biologist who writes her own analysis scripts, typed "add outlier filtering" into Claude Code and got code that didn't match how her lab processes sensor readings. She began to suspect that the tool wasn't suited to scientific work.

The request gave Claude little to build on. Claude Code works best as an effort multiplier: the more context and structure a person provides, the better the results. For context, Grace can find the scripts that already clean her sensor data and ask Claude to read them. She can also record the lab's conventions in CLAUDE.md, the file that Claude Code reads automatically in future conversations. For structure, she can describe the filter she wants, have Claude plan a solution without writing code yet, and ask for the implementation once the plan is solid.